# How to change a single setting from a Claude Code mod

This procedure turns off `spinnerTipsEnabled` in the merged settings by using a `settings.read` hook, the mod handler that runs when settings are read. It affects reads by other mods and, on Claude Code v2.1.304 or later, reads by Claude Code itself.

```javascript
on('settings.read', async ($, e, next) => {
  const read = await next(e)
  if (e.source || !read.value) return read
  return { value: { ...read.value, spinnerTipsEnabled: false } }
})
```

**Step 1: get the current answer.** `next(e)` calls the next handler in the chain and resolves to `{ value }` or `{ deny }`. The `value` is the merged settings, or a single source's settings when `e.source` is set. If a hook that runs after yours supplied its own `{ value }`, that is the one you receive.

**Step 2: pass through reads you don't want to touch.** `e.source` is a string naming the one source a mod requested, as in `$.settings.read({ source: 'policy' })`. It is absent for reads of the merged settings, so returning early when it is set limits the change to the merged view. The `!read.value` test catches a `{ deny }` from a later hook, which carries no `value` and should go back unchanged.

**Step 3: spread, then set.** When Claude Code is the reader, any key missing from your `value` is unset, so copy `read.value` before assigning your key. Each key you change has its whole value replaced, provided the new value fits that key's schema.

The technique has no effect on keys that Claude Code reads from each source separately, such as `env`. The built-in guard can also skip the hook in a mod you install or load with `--plugin-dir` on a Team or Enterprise login or a managed machine.